An existing WAV recording has to become raw PCM before a Zoom Video SDK virtual microphone can play it into a session, because the SDK expects uncompressed 16-bit mono audio at 32000 Hz. An MP3 needs the same treatment, with `input.mp3` swapped in as the input. The tool the Zoom plugin's Windows "Send Raw Audio" example uses for this preparation is FFmpeg:

```cmd
ffmpeg -i input.wav -f s16le -ar 32000 -ac 1 output.pcm
```